**The irreversible step that signs everyone out during a Claude IdP switch**

Everyone whose email address is on the organization's verified domains gets signed out at one point in a Claude or Claude Console identity provider switch, and that step cannot be reversed. Afterward, an email link lets them sign in until an administrator turns Require SSO on again. (Any Require SSO setting that is on should be turned off first to avoid blocking sign-ins.) The step is deleting the single sign-on connection: under "Manage SSO", the Danger zone contains "Delete connection", which is confirmed by typing DELETE CONNECTION.